`wag`, short for workload authorization grants, is one of the MCP credential types that a vault can hold in Claude Managed Agents (beta), alongside `mcp_oauth` and `static_bearer`. With this type you store no token. The agent calls an OAuth-protected MCP server under its own identity rather than as a user. Like the other MCP credentials, it is keyed by `mcp_server_url`.